A maintenance manager has no live link to her ticketing software, only a scheduled export. She asks whether the plant's combined data loses much, and whether old tickets could be mistaken for today's.

For the data-consolidate skill in the Claude for Manufacturing plugin, having no live connector to a CMMS (the maintenance management system, with Limble as the worked example) is the default and a minor degradation. The CMMS is one of roughly ten inputs, and assets and maintenance work orders arrive in the same scheduled export as everything else. The skill treats them identically.

One thing really changes: maintenance data inherits the export's freshness instead of being live. The skill tells Claude to name this explicitly in the freshness banner of the data quality report, so that nobody reads exported maintenance history as this morning's tickets.